**Testing `managedMcpServers` in Claude Code with `http://localhost:8080/mcp`. Localhost is exempt from HTTPS, right?**

No. Entries in `managedMcpServers`, the managed setting (v2.1.259 or later) that provides remote MCP servers to all users, need an `https://` URL. Claude Code refuses any plain `http://` address, and pointing it at `localhost` makes no difference. The entry is dropped, and `/status` shows a notice.

The `type` is restricted as well: it must be `http` or `sse`. As in `.mcp.json`, `streamable-http` is accepted as another name for `http`. This entry passes both checks:

```json
{
  "managedMcpServers": {
    "search": {
      "type": "http",
      "url": "https://search.example.com/mcp"
    }
  }
}
```

To test the setting, serve your MCP server over HTTPS.